**`inference_data_privacy` in a Claude API Workspace object**

`inference_data_privacy` is an object inside the Workspace returned by the beta Claude API endpoint Get Workspace (`GET /v1/organizations/workspaces/{workspace_id}`). It has three members, `human_review`, `safeguards_storage` and `transcripts_storage`, and each is itself an object holding a `type`. The example response shows `"disabled"` for `human_review` and `"internal"` for both storage settings:

```json
"inference_data_privacy": {
  "human_review": {
    "type": "disabled"
  },
  "safeguards_storage": {
    "type": "internal"
  },
  "transcripts_storage": {
    "type": "internal"
  }
}
```